Reading a current MCPToolset, the `mcp_toolset` object in a Messages API `tools` array, shows what each part replaced in Claude's beta MCP connector for Model Context Protocol (MCP) servers.

```json
{
  "type": "mcp_toolset",
  "mcp_server_name": "example-mcp",
  "default_config": {"enabled": false},
  "configs": {"tool1": {"enabled": true}}
}
```

An allowlist built with `configs` stands in for the array `tool_configuration.allowed_tools`. The `default_config.enabled` flag succeeds the boolean `tool_configuration.enabled`, and an old `false` maps to `default_config.enabled: false`. The toolset as a whole takes the place of the `tool_configuration` object. All three old fields belong to the deprecated `mcp-client-2025-04-04` version.